When a Claude API `/v1/messages` request is retried on a substitute model after a policy decline, the retry keeps the request's own `max_tokens` unless the caller gives another number. An omitted value and an explicit `null` both lead to that inherited setting. To use a different number for one fallback attempt, the caller sets the optional `max_tokens` field inside that attempt's `fallbacks` entry, an object of type `BetaFallbackParam`.

```
max_tokens: optional number or null
```